You start a reply, forward a message, or begin a new email in Outlook, and Claude is no longer next to what you are writing. To bring it back, select the Claude button from the draft and pin the pane once more. The cause is a known behavior of Claude for Outlook: opening any such draft can stop Claude while it works, and earlier pinning does not rule that out.